**Where an agent can work with GitHub repositories**

Teams building on the Claude API, Claude Platform on AWS, or Claude Models on Google Cloud (Anthropic managed) can have an agent clone and read repositories and create pull requests. Whichever of these platforms they use, and whichever supported model they pick, the capability is a beta. It is provided by GitHub access, part of Claude Managed Agents.